# Worked Example: From a CIM to an Investment Committee Deck

Priya is an investment analyst at a private equity firm. Her role is among those Claude for Financial Services is intended for, alongside hedge fund analysts, investment banking analysts, corporate finance teams, and portfolio and asset managers. She has received a CIM (confidential information memorandum) as a PDF and must prepare materials for her investment committee.

**Extraction.** She asks Claude to pull the financial data out of the CIM and lay it out in a structured Excel format. Claude handles PIBs (public information books) and data packs in the same way.

**Modeling.** Next she requests an LBO (leveraged buyout) model in Excel. Claude generates the formulas and structures the spreadsheet with proper formatting. It could also have built a DCF (discounted cash flow) or comparables analysis. Because Excel models may need manual review and adjustment for complex formulas, Priya checks those formulas herself.

**The memo.** She then has Claude generate the investment committee memo, covering financial analysis, market research and investment rationale. Claude can follow a firm's standard templates, so she asks it to use her firm's. It can also stay consistent across the sections of a lengthy document, which matters for a long memo.

**The slides.** Finally, she asks Claude to convert the memo from a Word document into a PowerPoint file; a PDF would also convert. Claude creates slide decks for investment committees and boards, but its PowerPoint creation has limited support for complex templates and formatting. Priya therefore looks over the layout before circulating the deck.